**From Monzo to Gradient Labs: Finding the Queries Worth Automating**

Gradient Labs is a small company based in Europe that works in financial services and builds on the Claude Platform. It is developing an AI-powered customer support platform for financial institutions. The platform follows standard operating procedures (SOPs), the complex multi-step processes that financial services require, with the precision and reliability that highly regulated environments demand.

The opportunity came into view at Monzo. While there, Dimitri Masin, Neal Lathia and Danai Antoniou noticed a pattern in customer support automation. Companies reported automation rates of 40-50%, yet the queries being automated were simple ones that took minimal time anyway. The real opportunity lay in complex, time-consuming queries, where automation creates meaningful operational impact, and Gradient Labs pursued that work.

A second choice concerned scope. Gradient Labs did not build a generic solution and concentrated specifically on financial services, where it had a deep understanding of regulatory requirements. Detecting vulnerable customers and preventing unauthorized financial advice are two such requirements. Knowing them let the company build appropriate guardrails from the start.

The third choice was the model. Gradient Labs evaluated multiple AI models and selected Claude to power the majority of its platform. Masin pointed to "Claude's ability to generate more natural, human-like, and authentic responses compared to other models." That quality made Claude the company's primary choice for response formulation, intent classification and reasoning over its knowledge graph. Anthropic's customer case study, which reports this judgment, does not name a Claude model version.